**The server's record of a work item lease in the Claude API**

Four pieces of information make up the server-side view of a lease on an environment work item. The lease's TTL (time to live) is given as the number `ttl_seconds`, and the item's current state as `state`. A boolean, `lease_extended`, accompanies them. The stored heartbeat appears in `last_heartbeat` as an RFC 3339 timestamp, which is null when no heartbeat has been recorded. The Claude API's beta Environments reference names this object `BetaWorkLeaseState`.